An agent at a market research company keeps failing to fetch pages from one supplier's website. The support engineer suspects that its cloud environment, which uses a restricted network policy, does not list that domain.

He can check with the `anthropic_beta_environment` data source in the Anthropic Terraform provider (public beta). The limited policy appears at `config.cloud.networking.limited` and has three read-only attributes. `allowed_hosts` is a List of String that specifies the domains the container can reach. The other two, `allow_mcp_servers` and `allow_package_managers`, are Booleans. Printing the host list shows whether the supplier's domain is on it.

```hcl
variable "environment_id" {
  type = string
}

data "anthropic_beta_environment" "research" {
  environment_id = var.environment_id
}

output "reachable_domains" {
  value = data.anthropic_beta_environment.research.config.cloud.networking.limited.allowed_hosts
}
```